A former litigator who recently joined a private equity firm tends to cross-examine company founders, and they give her short, guarded answers.

The `dd-meeting-prep` skill, in the private-equity plugin of Anthropic's anthropics/financial-services repository, includes advice on how to conduct a due diligence interview. It says to lead with open-ended questions, let management talk, and then follow up on specifics. It warns, "Don't lead the witness", which means asking neutral questions rather than ones that begin "isn't it true that...". It also says to take notes on body language and confidence levels, not just on the answers.

In practice she could open with one of the skill's own questions, such as "What are you most proud of? What would you do differently?" The skill says always to end with: "What haven't we asked about that we should?"